After a reorganization, a meal-kit company's menu-writing tool and its customer-email tool should both report Claude traces to the same dashboard, but only the first one does. The organization admin assumes he has to delete the setup and enter the monitoring key again.

Editing is enough. A telemetry destination tells the Claude API where to send OpenTelemetry spans, and the workspaces it covers are chosen when it is added but can be changed afterward in the Claude Console:

1. Open the OpenTelemetry settings page at `https://platform.claude.com/settings/opentelemetry`.
2. Make sure the **Workspace** filter shows **All**.
3. Click the destination.
4. Change its **Workspaces** section.
5. Click **Save**.

Changing destinations takes the admin role in the Console organization.